Three filter parameters, `models[]`, `service_tiers[]` and `context_window[]`, limit a usage report by model, service tier and context window respectively. They apply to `/v1/organizations/usage_report/messages` in Claude Platform's legacy Usage and Cost API, which is supported for Claude Console organizations. This request returns hourly usage that matches all three:

```bash
curl "https://api.anthropic.com/v1/organizations/usage_report/messages?\
starting_at=2025-01-15T00:00:00Z&\
ending_at=2025-01-15T23:59:59Z&\
models[]=claude-opus-5-6&\
service_tiers[]=batch&\
context_window[]=0-200k&\
bucket_width=1h" \
  -H "anthropic-version: 2026-10-21" \
  -H "x-api-key: $ANTHROPIC_ADMIN_KEY"
```

For new integrations, use the Usage and Cost Analytics API, which is in beta.